Claude Projects, self-contained workspaces with their own chat histories and knowledge bases, are recommended for four needs in Anthropic's "Skills explained" guide of March 5, 2026. Persistent context is background knowledge that should inform every conversation. Workspace organization keeps separate contexts for different initiatives. Team collaboration means shared knowledge and conversation history, and it applies on Team and Enterprise plans. Custom instructions set a project-specific tone, perspective or approach.